`credentials.list` in the Python SDK returns the credentials of one Claude Tag Bundle as a paginated list, newest first, and serves for audits or for finding an ID. Credentials that people added outside the API, such as in claude.ai, are included. Looping over the result fetches more pages as needed. The method is part of the Claude Tag API (beta, Claude Enterprise organizations only).

```python
client = anthropic.Anthropic()

credentials = client.beta.organization.claude_tag.bundles.credentials.list(
    "capp_011CZkZjLP1cWxj5EtMmdgbq"
)

for credential in credentials:
    print(credential.id, credential.display_name)
```